**Worked example: an unattended Managed Agents job in PHP**

A scheduled script has opened the event stream of a Claude Managed Agents session (beta) as `$stream`, sent its message, and must now collect the agent's text with no person at the keyboard.

The stream was opened with a streaming Guzzle transporter, because PHP's default buffered PSR-18 client would never return from an open-ended response. The `send()` call below needs no special transporter and runs on the default client.

```php
use Anthropic\Beta\Sessions\Events\ManagedAgentsUserToolConfirmationEventParams;

$output = '';
foreach ($stream as $event) {
    if ($event->type === 'agent.message') {
        foreach ($event->content as $block) {
            if ($block->type === 'text') {
                $output .= $block->text;
            }
        }
    }
    if (in_array($event->type, ['agent.tool_use', 'agent.mcp_tool_use'], true)
        && $event->evaluatedPermission === 'ask') {
        $client->beta->sessions->events->send(
            $session->id,
            events: [
                ManagedAgentsUserToolConfirmationEventParams::with(
                    result: 'deny',
                    toolUseID: $event->id,
                ),
            ],
        );
    }
    if ($event->type === 'session.status_idle' && $event->stopReason->type !== 'requires_action') {
        break;
    }
    if ($event->type === 'session.status_terminated') {
        break;
    }
}
$stream->close();
```

Text accumulates from `agent.message` events: the script walks the blocks in `content` and keeps only those of type `text`.

Whether a paused tool call proceeds is the developer's decision, normally made by asking someone or by applying a rule in a self-written function. This job is unattended, so every paused call gets `'deny'`. The reply is a `ManagedAgentsUserToolConfirmationEventParams` object that points to the paused event through `toolUseID: $event->id`.

Two events end the loop. One is `session.status_terminated`. The other is `session.status_idle` with any stop reason except `requires_action`, since that reason says the session expects something from the client and the script has to go on reading.